Members of a fitness app keep one coaching conversation open for weeks. The next release trims cost by moving an exercise catalog out of the `system` prompt sent to the Claude API, and the team plans to roll it out to everyone at once.

For conversations already in flight, that release is an edit. Moving content out of `system` or `tools` changes the bytes those conversations were built on. The harness should keep sending the stored `system` and `tools` bytes to existing conversations and use the new bytes only for new ones.

If the harness cannot do that, two costs follow. Each in-flight conversation takes one cold prompt-cache miss. And where the preserved-thinking check is enforced, which ties each thinking block to the conversation that produced it, those conversations are rejected until their thinking blocks are dropped. Which models are checked changes with releases.